**A code-editing agent that rarely asks for guidance**

Logs from a bug-fixing agent on the Claude API might show many file edits and hardly any consultation of the stronger model attached to it. That is a known tendency: in certain domains, coding above all, an executor model left without system-prompt direction under-uses its reviewer. The reviewer here is the advisor tool (`advisor_20260301`, in beta), through which a lower-cost executor obtains a plan or course correction from a more intelligent model. Explicit timing instructions in the executor's system prompt are the remedy.